**Q: For page two of the Claude usage report, do I send only the token, or the dates as well?**

Send the dates and the limit again, and add the token. In Anthropic's legacy Usage and Cost API, the follow-up request repeats the first request's `starting_at`, `ending_at` and `limit`, and passes the previous response's `next_page` value in a query parameter named `page`. Suppose a first request for January 2025 with `limit=7` returned `"has_more": true, "next_page": "page_xyz..."`. The second request is then:

```bash
curl "https://api.anthropic.com/v1/organizations/usage_report/messages?starting_at=2025-01-01T00:00:00Z&ending_at=2025-01-31T00:00:00Z&limit=7&page=page_xyz..." \
  -H "anthropic-version: 2026-10-21" \
  -H "x-api-key: $ANTHROPIC_ADMIN_KEY"
```

Note the two names: the response field is `next_page`, while the request parameter is `page`. Repeat with each new token until `has_more` is `false`. The endpoint requires Admin API credentials.